**Any warning sign that a workflow printout will fail?**

*Before I spend a turn asking my Claude Managed Agents (beta) coordinator to print its dynamic workflow, can I tell whether it still has it?*

Scan the primary thread for `agent.thread_context_compacted`. The agent reproduces the workflow from its own context, and after that event on the primary thread it may no longer have the workflow that it started the run with. The loss isn't certain, so the request could still work, but the turn is paid either way. Should you get a printout, check its phase names against the run's `workflow_run.created`. If the agent has lost it, work from the run's events and threads, and don't have the work repeated, since a new run has a new workflow.